Claude.ai's discovery sequence for an authorization server with a path has three URLs, according to a draft announcement in Anthropic's anthropics/claude-ai-mcp repository. The sequence applies when a Model Context Protocol (MCP) server implements Protected Resource Metadata (PRM) and PRM returns a value like the example `https://auth.example.com/oauth/tenant42`. The order is:

1. `https://auth.example.com/.well-known/oauth-authorization-server/oauth/tenant42`
2. `https://auth.example.com/.well-known/openid-configuration/oauth/tenant42`
3. `https://auth.example.com/oauth/tenant42/.well-known/openid-configuration`